**Q: I lost a whole afternoon before realizing the Zoom Windows SDK needs a message pump. Why on earth don't Zoom's docs say so?**

The Zoom plugin's Windows message loop guide offers four explanations. First, Windows developers are expected to already know about message pumps, the loops that retrieve and dispatch an application's Windows messages. Second, the sample code does use one, but in different patterns that might not be obvious. Third, it isn't explicitly required, because the SDK works fine in an app that already has a message loop. Fourth, the issue is platform-specific and affects only the Windows SDK. These are the guide's own reasons for the gap in the Zoom SDK documentation.